Two conditions can pause a Claude Enterprise member whose group shares one monthly amount: the member exhausts their personal monthly limit, or all the shared amounts available to them are spent. Each request is charged to the personal limit and the shared amount together, and spending may slightly exceed a limit before the pause takes effect. This is how pooled group budgets operate. Dividing the pool evenly to get the per-member limit is the wrong approach, since that limit is meant as a guardrail.